When a Claude Code Remote Control server starts and a session is already waiting for your phone or browser, that session was pre-created in the current directory. It stays there even under `--spawn worktree`, where only on-demand sessions receive isolated worktrees. Starting empty has a cost: stopping such a server makes Claude Code archive its sessions, and you can't resume them afterward. The setting behind this behavior is `--[no-]create-session-in-dir` on `claude remote-control`. Pre-creation is the default, and passing `--no-create-session-in-dir` turns it off.